**Import configuration: loading Claude Desktop bootstrap keys without MDM**

**Developer → Configure Third-Party Inference… → Import configuration** is where a Claude Desktop user loads the keys that point the app at a bootstrap server, the self-hosted endpoint that returns per-user configuration. Organizations without MDM (mobile device management) give each user a small JSON file containing `bootstrapUrl`, plus `bootstrapOidc` if they use a separate identity provider. A user can change or remove imported keys, so this path alone doesn't keep a device on the server's configuration.